Must a team switch releases to go back to an earlier database state in self-hosted Claude Managed Agents? No. The deployment can keep its current release and still have its database replaced with a backup. Wherever a step mentions the "old" release or the "new" release, read it as the release you already run. Client writes made since the backup started are gone afterward, just as in a rollback. The procedure is the ordinary database restore, performed without changing releases.